A warehouse-logistics company runs a dispatch agent on Claude through AWS, while a sister team reaches Claude through Microsoft's platform. Both see slow first tokens in long agent loops and want one shared fix that uploads only the latest turn.

Message threads suit this. A thread keeps the conversation on the server for a short time, so most validation and tokenizing work covers only the new turn. Threads are available in beta through the Messages API on four platforms:

- Claude API
- Claude Platform on AWS
- Claude Models on Google Cloud (Anthropic managed)
- Microsoft Foundry

The two teams can share the approach if the first uses Claude Platform on AWS and the second uses Microsoft Foundry. On either one, a request adds the `thread` parameter and the beta header `message-threads-2026-08-12`, and names a supported model such as `claude-sonnet-5`.